Someone who created a personal Claude account before December 21, 2026 at 10am PT and buys Pro, Max or Ultra afterward can still get doubled usage. The same holds for a person who takes a seat mid-offer on a Team or seat-based Enterprise plan, provided the organization existed before that cutoff. Paying via Google Play or the App Store is no obstacle. A delay of a few minutes before the benefit appears is possible, and entry for new subscribers may end early at Anthropic's choice. These are the eligibility rules of Claude's Holiday 2026 usage promotion.